**Test plan for a Managed Agents session client written in Java**

These cases cover a client that runs custom tools (tools executed by your own code) and that can rejoin a session through `client.beta().sessions().events()`. The field `evaluated_permission` on a tool call event states how the call may proceed, and the client must read it before doing anything else with the call.

| # | Given | Expected behaviour |
|---|---|---|
| 1 | An `agent.custom_tool_use` event evaluated as `deny` | The tool never runs, and no answer is sent. |
| 2 | The same event evaluated as `ask` | Confirmation comes first, and execution comes after it. |
| 3 | A confirmed custom call with event id `"sevt_abc123"` | The result is built with `.customToolUseId("sevt_abc123")`. |
| 4 | An id appears in the listed history and again on the stream | The live loop skips the second copy. |
| 5 | The history holds an `ask` with no confirmation and no result | The client answers it, as it would on the live stream. |
| 6 | An idle event with stop reason `requires_action` | The loop continues, and each paused call is answered at its own event. |
| 7 | An idle event with any other stop reason | The loop ends. |

Case 4 tests that both loops share one `HashSet<String>`, named `seenEventIds`. The history loop adds every past id, and the live loop relies on `add` returning false for a repeat:

```java
if (!seenEventIds.add(id)) continue;
```

Cases 6 and 7 exercise this branch:

```java
if (event.isSessionStatusIdle()) {
    if (!event.asSessionStatusIdle().stopReason().isRequiresAction()) break;
}
```

Cases 4 and 5 interact. Because the live loop skips every id already collected from the history, a pending `ask` listed there has to be handled by the history pass.